At a manufacturer that runs Slack Enterprise Grid, a collaboration tools analyst needs to handle the case where Claude's model or reply setting is traced to a channel under another workspace. He wants identifiers he can match against Slack's own records.

The Anthropic Terraform provider (public beta) supplies them in the `anthropic_beta_claude_tag_slack_workspace` data source, whose `sources` attribute names the settings level behind each value. `sources.model.slack_grid_channel` and `sources.reply_mode.slack_grid_channel` each hold a read-only `slack` attribute containing Slack's own identifiers for the channel under that other workspace.

Inside `slack` are two Strings. `channel_id` is Slack's identifier for the channel and starts with `C` or `G`, such as `C0456EFGH`. `workspace_id` is Slack's identifier for the workspace the channel is in and starts with `T`, such as `T0123ABCD`. For the reply mode he reads `sources.reply_mode.slack_grid_channel.slack.channel_id` and `sources.reply_mode.slack_grid_channel.slack.workspace_id`, and he substitutes `model` for the model setting.